An insurance quoting tool calls Claude through Amazon Bedrock and requests JSON that follows a schema, using structured outputs. Its logs show an occasional 400 error reading "the response could not be completed to match the schema." The engineer on call had been searching responses for a special stop reason and never found one.

Bedrock reports this failure differently. On the Claude API, models later than Claude 5.5 can return a 200 response with `stop_reason: "schema_enforcement_failed"` when output doesn't match the schema. On Amazon Bedrock, the request returns a 400 error instead, and for JSON outputs that error carries the wording above. A streamed request ends with an error, which might not give the reason.

The Bedrock integration therefore needs this case handled in its error path, for both plain and streamed calls, and it can't count on a streamed error to name the cause.